**Q: Our coding agent uses the advisor tool, and we're moving the main model from Claude Opus 5 to Claude Opus 5.6. Will we need to pick a different advisor?**

No, any advisor that is valid for Claude Opus 5 stays valid. In the Claude API's advisor tool (beta), your main model is the executor, and five executors share one advisor list: Claude Opus 5.6 (meant for long-running agentic coding and knowledge work), Claude Opus 5.5, Claude Opus 5, Claude Fable 5 and Claude Mythos 5.

The nine advisors they accept are:

- `claude-mythos-5-2` and `claude-fable-5-2`
- `claude-mythos-5-1` and `claude-fable-5-1`
- `claude-mythos-5` and `claude-fable-5`
- `claude-opus-5-6`, `claude-opus-5-5` and `claude-opus-5`